Sana leads a small analytics team and has limited Claude Code's reads to each project's folders. She likes the limit, but approving shell commands by hand slows her long planning sessions, and she asks whether something else can look at them first.

With `permissions.blockReadsOutsideWorkingDirectories` set to `true` (Claude Code v2.1.257 or later), Claude's file tools refuse reads outside the working directories, while some shell commands prompt for permission instead. Claude Code's auto mode classifier, the component that reviews commands in auto mode, can review shell commands that would otherwise prompt her.

Two conditions have to hold. The session must be in auto mode or plan mode, and it must use a direct connection to the Anthropic API. If Sana works in one of those modes over such a connection, the classifier can take on that review while the block stays on.